Message content classes are no longer nested under the message type's name in the Claude API PHP SDK for API version `2026-10-21`. A search of the codebase for `MessageParam\Content` finds the places that now need `MessageContentParam`, and the beta `BetaMessageParam\Content` gives way to `BetaMessageContentParam`. Projects that use PHPStan have one more search to run, because the shape types take the new names as well: `ContentShape` turns into `MessageContentParamShape`.